**Mixed easy and hard requests: which thinking mode?**

An application on Claude Platform may send a blend of quick lookups and difficult problems. Leaving Claude to decide, request by request, whether to reason in thinking blocks first and for how long is adaptive thinking. Fixing the token allowance for that reasoning yourself, by setting `budget_tokens` on every request, is the manual mode called extended thinking. Getting a reply without any thinking beforehand means turning off thinking, which not every model permits.